**Q: I assume the AI governance plugin in claude-for-legal starts from a built-in list of laws and applies them to my company by default. Correct?**

No. The cold-start-interview skill, which sets up the ai-governance-legal plugin in Anthropic's claude-for-legal repository, gives Claude the opposite instruction: "Do not assume any regulation applies." Claude is told to ask you first which regimes you think apply. It is then to research the AI-specific regulations currently in effect or pending in the jurisdictions where your company operates, deploys AI, or has affected parties. The skill also tells Claude to verify that what it finds is current, on the grounds that "This landscape changes quickly."